The Claude API unlink endpoint ends every connection of your app on a Linked billing customer's user profile (Claude Platform OAuth, beta). In this cURL call, `ANTHROPIC_AUTH_TOKEN` holds your operator service account's access token, `uprof_01HV9Z` is the user profile ID, and `oauth_app_id` carries your app's client ID.

```bash
curl https://api.anthropic.com/v1/user_profiles/uprof_01HV9Z/unlink \
  -H "authorization: Bearer $ANTHROPIC_AUTH_TOKEN" \
  -H "anthropic-version: 2026-10-21" \
  -H "anthropic-beta: user-profiles-search-2026-08-30" \
  -H "content-type: application/json" \
  -d '{"oauth_app_id": "clid_01ABcDeFgHiJkLmNoPqRsTuV"}'
```